**Comparison: the two components inside LaTeX to PDF**

The Claude marketplace page at claude.com/marketplace/plugins/latex-to-pdf presents LaTeX to PDF as a way to get a resume, CV, cover letter, paper or set of slides as a PDF. LaTeX, the markup in the plugin's name, is source text that is compiled into a finished document. The plugin includes two components, and the page describes them in different terms: one by where it connects and the other by when it applies.

| Component | How the listing describes it |
|---|---|
| Pagespool for LaTeX | It connects to api.pagespool.com. |
| latex-to-pdf | It is for use before writing or compiling LaTeX. |

The entry for Pagespool for LaTeX is a single statement of its connection address. The entry for latex-to-pdf is longer, because it gives example situations. Some concern the document that a person wants as a PDF: a resume, CV, cover letter, paper, thesis, report or Beamer slides. Others concern what the person already has, namely a .tex file or an Overleaf project to compile. These situations are introduced with the words "for example", so they illustrate when the component applies and do not form a closed list.

The component's examples are slightly wider than the plugin's opening summary. A thesis and a report appear only in the latex-to-pdf description, and that description says Beamer slides where the summary says a set of slides.